**House rules for a shared Python gateway to the Claude API**

Several teams route requests through one gateway. These rules concern thinking, the reasoning that Claude returns in `thinking` content blocks. Anthropic's thinking troubleshooting guidance, on which they rest, lists the following supported models:

```python
THINKING_TROUBLESHOOTING_MODELS = {
    "claude-haiku-4-5-20251001", "claude-opus-4-5-20251101",
    "claude-opus-4-6", "claude-sonnet-4-6",
    "claude-opus-4-7", "claude-opus-4-8",
    "claude-mythos-preview",
    "claude-fable-5", "claude-mythos-5", "claude-opus-5", "claude-sonnet-5",
    "claude-fable-5-1", "claude-mythos-5-1",
    "claude-fable-5-2", "claude-mythos-5-2",
    "claude-opus-5-5", "claude-sonnet-5-5", "claude-haiku-5-5",
    "claude-opus-5-6", "claude-sonnet-5-6",
}
```

**Rule 1: position means nothing, `type` means everything.** Take the answer from blocks of type `text`. When thinking is included, `content[0]` is the `thinking` block, so code that asks it for a `text` field fails.

**Rule 2: don't force a tool when reasoning should come first.** A `tool_choice` of `any`, or of a named tool, makes the call the first thing in the response. Teams that want thinking send `auto` and state in the prompt when the tool is to be called.

**Rule 3: leave the thinking setting alone inside a tool loop.** If it changes there, the API can drop thinking for that request and report no error. Between turns is the place for such a change.

**Rule 4: protect the cache.** A change that respects Rule 3 can still cost cache hits. The cached prompt includes `thinking.type` and the top-level effort, so a new value can keep cached content from matching. Hold both steady from the first message of a conversation to the last. A team that needs different effort midway uses per-message effort, which preserves the cache.